**Which error code should I handle when archiving an issuer?**

*I'm adding error handling around the Claude API call that archives a federation issuer. Are there endpoint-specific codes, and where do I find them in the response?*

For Archive Federation Issuer (`POST /v1/organizations/federation_issuers/{federation_issuer_id}/archive`), the listed error code is `sandbox_egress_restricted`, which comes with HTTP status 403. Read it from `error.details.error_code` in the response body.

Your handler should cover more than that one code. Like any method, this endpoint can return the general HTTP errors of the Claude API. It also rejects the request with HTTP 400 when a live (non-archived) federation rule still references the issuer, which is the external OIDC identity provider you're trying to archive.